`max_tool_calls` is an `expected` key in the case shape of the commerce-evals skill (commerce-builder plugin, anthropics/commerce-agents). Its value is set from what a well-behaved agent needs for the turn. The author allows for the fact that a multi-item request fans out several searches in one round. The turn's `present_suggestions` call is not counted toward the number.

```json
"max_tool_calls": 0
```